# Porting notes: moving an installation-setting script from Python to another SDK

A Claude Enterprise team has a Python script that sets who can use an organization-owned plugin through the Plugins API, and wants the same logic in Go, C#, Java or PHP. The original call, made with an Enterprise Admin API key:

```python
client = anthropic.Anthropic()

setting = client.organization.plugins.installation_settings.update(
    "rbac_group_01F3xQqQzXyWvUtSrQpOnMlK",
    plugin_id="plugin_01Hq3vX8kZcN2mB7pR4tY9wL",
    installation_preference="available",
)
```

**What stays the same.** Underneath is `POST /v1/organizations/plugins/{plugin_id}/installation_settings/{target}`, which needs the `write:plugins` scope. Python takes the target, here a group ID, as the positional argument. The body has one field, it is required, and it holds `required`, `auto_install`, `available` or `not_available`. A single call covers both creating the setting and changing it, and repeating the current value changes nothing.

**What gets renamed.**

| API field | Java, PHP | C#, Go |
| --- | --- | --- |
| `installation_preference` | `installationPreference` | `InstallationPreference` |
| `organization_installation_preference_inherited` | `organizationInstallationPreferenceInherited` | `OrganizationInstallationPreferenceInherited` |

**What not to model.** The response is a `plugin_installation_setting` with `plugin_id`, `target`, `installation_preference`, `created_at` and `updated_at`. For a group, `target` is `{"type": "rbac_group", "rbac_group_id": ...}`. No `id` is present, so the ported code should key settings on the pair `(plugin_id, target)`.

**What to test after the port.** The inherited flag in the table says whether the plugin takes its organization-wide value from its marketplace's default. A write to the `organization` target turns the flag `false`, even when the value written equals the default, and the plugin stops following later changes to that default. Removing the organization-wide setting restores inheritance and leaves group settings as they were. A test that writes this target should remove it afterward if the plugin inherited before.